Before handing over her first cell counter export, a graduate student named Wen asks what will happen to the file and what she will get back.

The instrument-data-to-allotrope skill, in the bio-research plugin of Anthropic's anthropics/knowledge-work-plugins repository, follows a four-step workflow:

1. **Detect the instrument type** from the file contents. The type is either auto-detected or specified by the user.
2. **Parse the file** with the allotropy library (native parsing) or with a flexible fallback parser.
3. **Generate outputs**: Allotrope Simple Model (ASM) JSON with the full semantic structure, a flattened CSV in 2D tabular format, and Python parser code for handoff to a data engineer.
4. **Deliver** the files with a summary and usage instructions.

Wen can name her instrument at the first step or leave it to detection. The parser code from the third step is what she would pass to her institute's data engineer.